**Every `tool_use` block gets its `tool_result`, failures included**

`tool_result` blocks must cover all the `tool_use` blocks in Claude's assistant content, one result per call, in the `user` message that replies to it. The Claude API makes no exception for a tool that failed. Its call is still answered, with `is_error` set to `true`. Below, two calls are answered although the second one hit an error.

```json
{
  "role": "user",
  "content": [
    { "type": "tool_result", "tool_use_id": "toolu_01", "content": "15 degrees" },
    {
      "type": "tool_result",
      "tool_use_id": "toolu_02",
      "content": "ConnectionError: the weather service API is not available (HTTP 500)",
      "is_error": true
    }
  ]
}
```